**Location of the HIPAA configuration in Claude's Admin settings**

The HIPAA configuration for a Claude organization is shown in Admin settings, under the heading Data and privacy. Two links appear with it there. One leads to the Business Associate Agreement (BAA), which an eligible admin reviews and accepts in the self-serve HIPAA flow, and the other leads to the guide. Enabling the configuration is permanent, since it can't be turned off.